**Where should a per-step nudge go in a Claude API tool loop? Right now I add it, then remove it before the next call.**

Removing it is the problem: the history that you send next no longer matches the cached prefix, so the messages cache is invalidated from that point on. The cache-preserving pattern is to append the nudge as a text block after the `tool_result` blocks in the user message, and never delete it. Earlier copies stay in the transcript, and each new step adds its own. This needs no beta header. On models that support mid-conversation system messages, the beta `mid-conversation-system-clear-at-2026-08-21` offers an alternative: a turn-scoped system message with `clear_at: "next_user_message"`, which you also leave in the transcript.